The Claude Tag guide for startups, Anthropic's November 13, 2026 article based on interviews at eight startups, reports one experience common to everyone it spoke with. Each described an "aha!" moment. It came when they realized that a Claude Tag conversation in Slack lasting minutes had either replaced days of work or uncovered insights that would otherwise have remained hidden.